**`max` and `low`: opposite ends of effort on Claude Sonnet 5**

`max` and `low` bound the range of the effort parameter, which trades intelligence against token spend on Claude Sonnet 5. `max` provides absolute maximum capability and places no constraints on token spending. `low` is meant to be reserved for short, scoped tasks and for latency-sensitive workloads that are not intelligence-sensitive. On moderately complex tasks, `low` carries some risk of under-thinking.